**I assumed prompt optimization was open-ended and planned ten iterations per Claude model. Is that reasonable for a cost project?**

Ten is well past the recommended limit. When you run an eval-driven search to lower a Claude app's cost at equal or better quality, cap the prompt rounds at about 3-4 per model. The cap is counted per model, so it applies to each model whose prompt you tune.

Treat it as a ceiling and not as a target. The wins tend to arrive in rounds 1-2, and you should end sooner if two consecutive variants fail to beat your current best configuration by more than the eval's run-to-run noise. Whichever condition arrives first ends the prompt work for that model.